**Q: How should I structure a prompt asking Claude to build volunteer program infrastructure?**

Describe the organization and its problem first, then itemize what you want. The example prompt in Claude Academy's volunteer management use case opens this way: a nonprofit providing tutoring and reading programs has 45 volunteers, outdated role descriptions, inconsistent onboarding, and volunteer records kept in scattered spreadsheets. It then lists four deliverables, each with its own contents:

1. Role descriptions for four volunteer positions
2. An onboarding system, including a welcome packet and a volunteer handbook
3. Communication templates, such as a welcome email and training reminders
4. A tracking system for contact info, hours, training completion and impact metrics